After an hour of planning a database migration with her agent, Hannah wants to explore a riskier design. She also wants the careful plan left exactly as it is. So far she has been pasting the old exchange into a fresh conversation by hand.

The TypeScript Agent SDK offers `forkSession()` for this. It copies a session's transcript into a new session, so the conversation can go in another direction while the original session stays unchanged. The signature is `forkSession(sessionId: string, options?: ForkSessionOptions): Promise<ForkSessionResult>`, and `sessionId` is the UUID of the session to copy.

```typescript
import { forkSession, listSessions } from "@anthropic-ai/claude-agent-sdk";

const [latest] = await listSessions({ dir: "/path/to/project", limit: 1 });

if (latest) {
  const { sessionId } = await forkSession(latest.sessionId);
  console.log(`New session: ${sessionId}`);
}
```

Hannah continues the copy by passing the returned `sessionId` as `resume`. The fork doesn't include the original's file checkpoints.